**A plugin missing from a git marketplace after Claude Desktop v18.19841.1**

If a plugin dropped out of a git-hosted marketplace after the update to Claude Desktop v18.19841.1 (2026-12-01), its folder or manifest may be a submodule or a symbolic link that the app is unable to copy. Plugins built that way are omitted. The repair has two steps, in order: swap in real files, then move the pin. That release started substituting copies of link targets for symbolic links and re-fetched these marketplaces once updated, with no exception for a pinned commit. The configuration key that this change belongs to is `allowedPluginMarketplaces`.